**How to order a Claude rollout at a nonprofit, following Anthropic's webinar "Claude IT Setup for Nonprofits"**

Suppose you work at a nonprofit and the admin login for Claude has come to you. Anthropic's on-demand webinar "Claude IT Setup for Nonprofits" is addressed to you just as much as to an IT lead or someone in Security, since it is a working session for whichever person administers Claude at the organization.

**Follow the phases in sequence.** Start with identity and sign-in. Data settings come second and features third. Launch is the fourth phase, and the fifth and last is bringing existing accounts into your organization. The webinar gives this as the order in which the work should happen.

**Find each control.** The settings live in the Claude admin console, where the administrator configures Claude for the organization. During the session you are shown exactly where each one sits.

**Learn which changes need leadership first.** Some settings call for a leadership decision before you alter them, and the webinar identifies which ones those are.

**Check your work before inviting colleagues.** Testing and verification come ahead of the invitation to the rest of the team. For this the webinar supplies a checklist in which every step appears together with its path in the admin console.

Anthropic describes the intended result of the session as an organization that has gone from "provisioned" to "configured and in use".